Before launch, the founder of a genealogy-research assistant sketches access tiers on a whiteboard and plans to give her senior engineer all three at once, "to be safe." The product uses Claude Models on Google Cloud (Anthropic managed), which already ships three predefined Google Cloud IAM roles, and stacking them is unnecessary because each one contains the one below.

| Role | Display name | What it holds |
| --- | --- | --- |
| `roles/claude.viewer` | Claude Viewer | Every `get` and `list` permission on workspace resources |
| `roles/claude.user` | Claude User | Viewer's permissions plus every other permission on workspace resources |
| `roles/claude.admin` | Claude Admin | User's permissions plus those checked on the Anthropic organization |

A single grant of `roles/claude.admin` gives the engineer everything the other two would. If he only builds against workspace resources, `roles/claude.user` is enough. Either way, the founder grants the role on the Google Cloud project.